A purchase request for tuning a phone-accessory store's support agent lists one line: evaluation runs. It is missing the line that may be bigger.

The Claude API skill's `hillclimb` command consumes tokens of its own while it searches. In Anthropic's first tau2-bench retail search, on September 6, 2026, those tokens cost $228 USD, while the evaluation runs cost $179 USD. The return is the other half of the request. That search moved from Claude Opus 5 at default effort to Claude Sonnet 5 at `low` effort with one prompt edit. Counting the agent's tokens alone, a task went from $0.135 USD to $0.047 USD, or from about $1,350 USD to $470 USD a month at 10,000 conversations. The store should budget both cost lines and weigh them against its own conversation volume.